**What the Research Desk seed command resets**

The seed command in Anthropic's Research Desk workshop (anthropics/cwc-workshops, Claude Managed Agents) does more than analyze tickers:

```bash
npm run seed -- NVDA AMD --reset
```

It clears `head_session_id` so the live chat begins a fresh conversation, clears the progress file of the bundled workshop coach, and restores the workshop stubs using these commands, scoped to the `research-desk` directory:

```bash
git checkout HEAD -- .
git clean -fd src
```

Uncommitted code changes in that directory are discarded. `desk.json` and `outputs/` survive because they are gitignored.